A platform administrator routes all Claude Code traffic through an in-house proxy configured with `ANTHROPIC_BASE_URL`. Developers asked for cached context to last an hour, and he needs to know what the proxy must do so that their request reaches the API intact.

The prompt cache lifetime is called the TTL (time to live), and part of Claude Code's request for the one-hour TTL travels in the `anthropic-beta` header. An LLM gateway set with `ANTHROPIC_BASE_URL` therefore has to forward that header unchanged. He configures the proxy to pass it through without stripping or rewriting it.

The Claude apps gateway works differently. There an administrator requests the one-hour TTL in a gateway policy, so developers should ask their administrator for it.

To confirm the result, run `claude -p "hello" --output-format json` and look for tokens under `ephemeral_1h_input_tokens` in `usage.cache_creation`.